**Q: Gateway now warns about `chatTabEnabled` at startup. Why?**

That warning came with Claude Code 2.1.340, released December 8, 2026. The release added gateway startup warnings for four settings that Claude Desktop stops accepting on December 17, 2026, and `chatTabEnabled` is one of the four. The message gives you notice of that date, so review your gateway configuration for the settings it flags. A related change followed in 2.1.341 (December 9, 2026): when a `desktop` setting is one that Claude Desktop has removed, the gateway was changed to start with a warning instead of not starting.